A market-research tool has a lead agent that hands work to helper agents running on different models. Halfway through a job, the developer wants to tell it to limit the analysis to European competitors, and asks whether every helper's model has to be vetted first.

In Claude Managed Agents (beta), that kind of update is a `system.message` event, which appends system-level context mid-session. It lands on the primary thread only. For that reason the API checks just the agent's primary model for mid-conversation system support and does not check the models of subagents, the helper agents.

Two things follow. A subagent on an unsupported model will not cause the event to be rejected, while an unsupported primary model produces the validation error `model_does_not_support_mid_conversation_system`. The developer also should not count on the event being delivered to subagent threads, since only the primary thread receives it.